**Q: I thought hooks could only rewrite results from MCP tools, using `updatedMCPToolOutput`. Can I change a built-in tool's output before Claude reads it?**

Yes. `updatedMCPToolOutput` is the older field, and it replaces MCP tool output only. In a Claude Agent SDK `PostToolUse` hook, which fires after a tool call succeeds, set `updatedToolOutput` inside `hookSpecificOutput` to replace the output before Claude sees it. It works for built-in tools and MCP tools, in both the Python and TypeScript SDKs.

To keep the result and add to it, use `additionalContext`, which appends information to the tool result:

```python
async def add_note(input_data, tool_use_id, context):
    return {
        "hookSpecificOutput": {
            "hookEventName": input_data["hook_event_name"],
            "additionalContext": "Run the test suite after editing this file.",
        }
    }
```